Hana's travel-booking agent depends on its memory store all day. She'd like to try an automated reorganization but planned to write a backup script first, worried that the live notes would be rewritten.

With the default setting, the live store isn't touched. In the Claude API, `POST /v1/dreams` starts a dream, an asynchronous job that reorganizes a memory store using past sessions. Its optional `output_behavior` parameter decides where the result goes, and leaving it out is the same as sending:

```json
"output_behavior": {"type": "create_new"}
```

The dream then writes to a new memory store that starts as a copy of the input store and lives in the same workspace as the dream. The input store stays unchanged, so Hana can compare the two once `status` is `completed`. The endpoint is in beta (`anthropic-beta: dreaming-2026-04-21`), and the Dreams API is in research preview.